# Questions about installing, updating and logging in to Claude Code

**Why does an npm installation show a deprecation notice?**
Claude Code 2.1.15, dated January 21, 2026, added that notification. It directed people to the following command, or to the setup documentation for further options:

```bash
claude install
```

**Where can a user see the update channel and which versions are available?**
In `/doctor`. Version 2.1.6 (January 13, 2026) gave that command an Updates section listing the auto-update channel and the available npm versions, stable and latest.

**The browser didn't open during login. What now?**
Press `c`. Version 2.1.10 (January 17, 2026) added the key as a shortcut that copies the OAuth URL for exactly this case, when the browser fails to open automatically.

**The login or Console address shows platform.claude.com, but older notes say console.anthropic.com. Which is newer?**
platform.claude.com is the newer one. Version 2.1.7 (January 14, 2026) changed both the OAuth URLs and the API Console URLs from console.anthropic.com to platform.claude.com.

**After installing, how can one setting be found quickly?**
Open `/config` and search. Search for filtering settings came with 2.1.6.

**Can `/stats` be limited to a period?**
Yes. The 2.1.6 release added date range filtering, with the `r` key cycling between Last 7 days, Last 30 days and All time.

**How is the installed version checked?**
Run `claude --version`.